**`mcp_tool` hooks and managed `PostToolUse` hooks in 2.1.354**

`mcp_tool` hooks were changed in Claude Code 2.1.354 (December 21, 2026) to retry instead of blocking when their server restarts or its connection keeps dropping. Because of the retry, they may run twice. To block if the retry fails, set:

```
"onFailure": "block"
```

Managed `PostToolUse` hooks changed in that release too. A failed tool call stays an error when they rewrite its output, so they can't turn it into a success.